**Putting an MCP resource inside a message to Claude (Python)**

To have Claude summarize a document that a Model Context Protocol (MCP) server exposes as a resource, a Python application reads it by URI through its own MCP session and places it in the user turn as a content block. A text block in the same `content` list carries the instruction. The Anthropic SDK helper that produces the block is `mcp_resource_to_content`, found in `anthropic.lib.tools.mcp`.

```python
from anthropic.lib.tools.mcp import mcp_resource_to_content

# client: AsyncAnthropic(); mcp_client: initialized ClientSession
resource = await mcp_client.read_resource(uri="file:///path/to/doc.txt")
content = [
    mcp_resource_to_content(resource),
    {"type": "text", "text": "Summarize this document"},
]

response = await client.beta.messages.create(
    model="claude-opus-5-6",
    max_tokens=1024,
    messages=[{"role": "user", "content": content}],
)
```